Product teams that want Claude to help run the end-to-end product lifecycle, from the backlog and PRDs to customer feedback, roadmaps and strategic OKRs, can connect it directly to the data held in their product management platform. One such platform is Craft.io, whose Claude marketplace page is claude.com/marketplace/plugins/craft-io. PRD stands for product requirements document, and OKR for objectives and key results.